**Administrator privileges and the Claude Desktop for Windows installer**

Administrator privileges are required for an individual installation of Claude Desktop for Windows with full feature support, including Claude Cowork. During such an installation the user sees a Windows UAC (User Account Control) prompt. A person without admin access is still able to install Claude, with one limitation: Cowork on desktop will not be available in that installation. The user-friendly installer comes from the Claude download page.